Each domain entry in a Claude Tag Bundle pairs a set of named hosts with an action, either `allow` or `block`, and so controls which services Claude can reach. Three jobs suit domain entries. They open a service that takes no credential, such as a status API. They stop Claude's requests to a host. They also give an auditor a record of which hosts the Bundle allows or blocks. Entries are managed through the Claude Tag API, a beta for Claude Enterprise organizations only.